**Q: Besides the org settings themselves, what else can I get out of the `admin` query in TRES Finance?**

According to the tres-settings-management skill in the TRES Finance plugin for Claude Code, the TRES GraphQL `admin` query exposes three fields alongside `organizationSettings`. The `orgName` field holds the organization's display name. The `disabledPlatforms` field is a quick list of platforms (blockchains or exchanges) whose collection is fully disabled. The `auth0Connections` field lists the available SSO login methods.

When the only question is which platforms are turned off, the skill's quick check is a one-line query:

```graphql
query { admin { disabledPlatforms } }
```